What happens when a required field is deliberately left out of a Messages request in the Anthropic Java SDK depends on the field and the method. Omitting `model` or `maxTokens` makes `create()` and `createStreaming()` throw an exception. Omitting `messages` makes `createStreaming()` throw as well, while `create()` gets an error back from the Claude API. Forced omission therefore works for only some required parameters. The way to request it is to give the parameter's builder method `JsonMissing.of()`, imported from `com.anthropic.core.JsonMissing`:

```java
.messages(JsonMissing.of())
```